**Why Anthropic says to use plugins only from trusted developers**

Anthropic does not control which tools plugin developers make available. It also says it is unable to verify either that those tools will work as intended or that they will remain unchanged. For these reasons, users are told to limit themselves to plugins from developers they trust. This caution is printed on the Claude marketplace page for the Zoho Books plugin, which connects MCP (Model Context Protocol) to Zoho Books.